"It failed at 2:01, so I rebuilt everything," reports a developer setting up a hotel concierge chatbot, who had assigned Anthropic a role on an Azure vault at 2:00. The rebuild was probably unnecessary. When a customer-managed encryption key (CMEK) in Azure Key Vault is verified for Claude Platform, a new role assignment can take a few minutes to come into effect. The fix is to wait and then click **Verify** in the Claude Console again.

A failure that outlasts the wait may have another cause. The vault's network rules can block Anthropic, in which case the developer compares those rules with the vault settings that Anthropic needs. A wrong organization tag or an unsupported key type can fail the same check.